A privacy counsel reviewing his finished setup has limited time and asks which setting deserves the most attention. The cold-start-interview skill of the regulatory-legal plugin, in Anthropic's claude-for-legal repository, points to the materiality threshold. This is the filter that sorts each new development into an immediate alert, the weekly digest, or an FYI. The skill has Claude present it with these words: "Here's the watchlist and the threshold. The threshold is the part to tune — too tight and you miss things, too loose and you stop reading the digests."

The warning names a failure in each direction. If he marks too few kinds of development as worth seeing, something relevant never reaches him. If he marks too many, the digests fill with noise and he stops opening them.